Lectern is a real-time live training companion that Blank Metal built internally to run Claude Code and Claude Cowork sessions. The presenter controls a shared session, and participants can either follow along in real time or navigate the material at their own pace. Elli Rader, Blank Metal's Chief Revenue Officer, told Anthropic that most people run it side by side with their terminal so they can implement immediately rather than just watching a demo.